# Troubleshooting Claude Code OpenTelemetry Dashboards

These entries cover dashboards that receive Claude Code telemetry through OpenTelemetry but show it incompletely.

**Sessions from the Claude Desktop app are missing.** Check for a filter on the resource attribute `service.name = claude-code`. That value is the default for terminal sessions. Local, SSH and WSL sessions from the Desktop app's Code tab use `claude-code-desktop` by default, so add that value to the filter in dashboards and collector pipelines alike.

**A version breakdown shows numbers that aren't Claude Code versions.** By default, local Code tab sessions put the Desktop app version in `service.version`, where other sessions put the Claude Code version.

**Cost can't be broken down by skill or MCP server.** The cost and token counters hide agent, skill, plugin, and MCP server and tool names, and so do the `api_request`, `api_error` and `api_refusal` events. Setting `OTEL_LOG_TOOL_DETAILS=1` reveals them. The same flag adds the verbatim `command_name` of custom, plugin and MCP commands to `user_prompt` events, and input-derived attributes such as `file_path` to the `claude_code.tool` trace span, plus `tool_input` under detailed beta tracing. It also logs tool arguments, which may contain sensitive values.

**Raw API body events have no inline body.** With `OTEL_LOG_RAW_API_BODIES=file:<dir>`, events carry a `body_ref` path, and the untruncated bodies sit in `.request.json` and `.response.json` files under that directory. Ship the directory with a log collector or sidecar rather than through the telemetry stream. With `=1`, the `api_request_body` and `api_response_body` events hold the JSON payload in `body`, cut at the content limit (60 KB by default).

For a ready-made setup, the Claude Code ROI Measurement Guide (https://github.com/anthropics/claude-code-monitoring-guide) provides Docker Compose configurations, Prometheus and OpenTelemetry setups, and productivity report templates integrated with tools like Linear.